**Q: Is there a LaunchDarkly plugin for Claude? What's in it, roughly?**

Yes. The Claude plugin marketplace lists a plugin named LaunchDarkly, described as "LaunchDarkly agent skills and MCP servers for feature flag management, AgentControl, and metrics." Those three areas map to different jobs. Feature flag management covers creating flags, rolling them out, and cleaning up finished ones. AgentControl covers the configs that define models and prompts for your AI agents. Metrics covers choosing and creating measurements for experiments and rollouts. The plugin bundles two kinds of components: skills, which give Claude LaunchDarkly-specific workflows, and an MCP server connection to LaunchDarkly.